**We run Claude Managed Agents on a schedule. Can those runs have a spend cap, and is clearing it permanent the way it is for sessions?**

Scheduled deployments can carry a budget, and it is copied onto each session that the deployment fires. The update rules differ from those of a session budget, the hard spend ceiling on one session. On a session, a budget can be set only at creation, and removing it with `budget: null` is one-way. A deployment's budget is more flexible: you can clear it and add it again later. The permanence you're thinking of applies to the budget on an individual session.